**Can `state`, `nonce` and the PKCE verifier be constants in my config file? Python back end, Sign in with Claude, pushed authorization request.**

Generate them anew for every click on the sign-in button. The Python pattern uses the standard `secrets` module for the three random values and authlib to derive the code challenge from the code verifier:

```python
import secrets
from authlib.oauth2.rfc7636 import create_s256_code_challenge

state = secrets.token_urlsafe(32)
nonce = secrets.token_urlsafe(32)
code_verifier = secrets.token_urlsafe(64)
code_challenge = create_s256_code_challenge(code_verifier)
```

The `state`, `nonce` and `code_challenge` go in the JSON body that your back end posts to `https://auth.claude.com/v1/oauth/par`, with `code_challenge_method` set to `"S256"`. The verifier isn't part of that request. Store it in the user's session and send it later with the authorization code. All of this is beta, so details may change.